**An admin pasted me four unlabeled IDs for Claude federation. Which is which?**

*One starts `fdrl_`, one `svac_`, one `wrkspc_`, and one is a plain UUID. Target is an EKS pod.*

The prefixes tell you. For Claude API Workload Identity Federation, `fdrl_...` is the federation rule, `svac_...` the Anthropic service account, `wrkspc_...` the workspace, and the UUID your organization. Set them as container `env` entries in the Pod spec:

```yaml
env:
  - name: ANTHROPIC_FEDERATION_RULE_ID
    value: fdrl_...
  - name: ANTHROPIC_ORGANIZATION_ID
    value: 00000000-0000-0000-0000-000000000000
  - name: ANTHROPIC_SERVICE_ACCOUNT_ID
    value: svac_...
  - name: ANTHROPIC_WORKSPACE_ID
    value: wrkspc_...
```

`ANTHROPIC_WORKSPACE_ID` is required when the federation rule covers multiple workspaces.